Claude Haiku 5.5, used as the subagent model at its default `medium` effort, lowered both cost and quality relative to Claude Sonnet 5.5 subagents on Anthropic's internal defect-search benchmark on Claude Managed Agents. Results for Claude Haiku 5.5 subagents, by orchestrator at `high` effort:

| Orchestrator | Mean F1 | Mean cost per run |
| --- | --- | --- |
| Claude Opus 5.5 | 0.677 | $47 USD |
| Claude Fable 5.1 | 0.687 | $88 USD |
| Claude Fable 5.2 | 0.716 | $85 USD |

With Claude Sonnet 5.5 subagents, the same orchestrators scored 0.825 to 0.833 for $139 to $172 USD.